A consumer-sector analyst built the spreadsheet her portfolio manager relies on, and he keeps asking what happens if margins slip. She is wary of anyone changing her workbook in ways she can't trace.

The what-if use case in Anthropic's guide "The AI Investment Firm" addresses both concerns. Given a scenario such as "gross margin down 200 basis points and the buyback halves" or, for a deal team, "exit at 9x in year four," Claude flexes the drivers in the analyst's Excel model, adjusting the inputs the scenario names. It then lists exactly which cells changed. With that list, she and her manager can check the math cell by cell. The guide says this lets the team focus its discussion on whether the assumptions hold.